Before opening a pull request, Rafael wants to read everything his feature branch adds. Claude Code's side view of changes shows him only what happened since he sat down today.

That view is the diff panel, opened with `/diff` in fullscreen rendering, in a git repository, with at least 110 columns and Claude Code v2.1.287 or later. Pressing `Ctrl+X B` while it is open changes what the panel compares against, cycling through three choices:

1. This session's changes.
2. Uncommitted changes as one list.
3. Everything since the branch split from the default branch.

Starting from the first, Rafael presses the shortcut twice to reach the third. Claude Code remembers the choice for each repository, so his other projects keep their own. If `Ctrl+X B` doesn't suit him, he can rebind the key.